**Q: Our device minutes matter to us. Am I right that Claude won't spin up a Revyl cloud device on its own?**

Yes, that matches Revyl's Claude marketplace listing. Starting a device uses your organization's device time, so the listing says Claude starts one only when you ask. When you do ask, the Revyl plugin lets Claude start a live iOS or Android cloud device, capture screenshots of the running device so you can check a change, and stop the device again. The tools for these steps are `start_device_session`, `screenshot` and `stop_device_session`. To see which device sessions are already running, Claude can use `list_device_sessions`.